On a six-person mobile app team, Lena has her own preferences for how Claude Code works with her on this one project. Her teammates work differently, and she doesn't want her habits to land in the shared notes that everyone pulls from git.

The claude-md-improver skill in Anthropic's CLAUDE.md Management plugin recommends a separate file for this. Personal preferences that are not shared with the team go in `.claude.local.md`, and that file should be added to `.gitignore`. Lena creates `./.claude.local.md`, writes her preferences there, and adds this line to `.gitignore`:

```
.claude.local.md
```

The skill separates the two files by purpose. The project root `./CLAUDE.md` is the primary project context, checked into git and shared with the team. The local override file holds personal or local settings, is gitignored, and is not shared.